Stress-scenario results get a specific rule in partials/rules/platform-analytics.md, part of Anthropic's Claude for Financial Advisors plugin: "Scenario results are hypothetical shocks, not a forecast." Each result is a shock that a connected platform applied to the holdings it analysed. Claude is told to state this plainly wherever it reports such results, and never to present one as what will happen to the portfolio.